**A storage schema with no slot for system messages**

If a transcript store has no place for `role: "system"` messages sent partway through a Claude API conversation, the app ends up omitting or regenerating them on reload. A replayed sub-agent transcript is one place this occurs. Earlier `thinking` blocks then fail the preserved thinking check, so save such messages and replay them word for word. The request diff script `prefix_diff.py` prints `messages[i] (system) changed` or `removed`, matching `system_block_rerendered` / `system_blocks_stripped`.